**Q: Three months after fine-tuning Claude, our paralegals still catch some bad summaries. Does that mean the training failed?**

Not necessarily. Fine-tuning Claude for legal summarization, that is, retraining it on your own dataset of documents and corrected summaries, is not a one-time process. The misses your paralegals are finding are the input for the next round. As Claude keeps generating summaries, add the new examples where it underperformed and use them to refine its capabilities further. Repeated over time, this continuous feedback loop results in a model that is highly specialized for your legal summarization tasks. Those rounds run through Amazon Bedrock, currently the only platform that offers fine-tuning for Claude.